A DSMB (data and safety monitoring board), as Anthropic's clinical-trial-protocol skill in the anthropics/healthcare repository describes it for protocol Section 10.6, consists of 3-7 independent experts (clinical, biostatistician, ethicist) and operates under a formal charter. It meets quarterly, semi-annually or annually, with closed sessions for unblinded data and open sessions for blinded data. The board reviews unblinded safety and efficacy data, assesses benefit-risk, evaluates stopping rules, and recommends whether to continue, modify or terminate the study.